**Support tickets in Epiq Access: checkable from Claude?**

Yes. Checking support issues and their status is one of the uses named in the Claude marketplace listing for the Epiq Access plugin. The example question it offers is "Do I have any open tickets?" You ask in plain language, and the listing says this kind of data can be identified without navigating the Epiq Access platform. Two of the plugin's listed tools have support tickets in their names: `get_my_support_tickets` and `get_support_ticket_details`. The listing also states that the same Epiq Access permissions and controls apply.